If a Claude Managed Agents call to `GET /v1/memory_stores/{memory_store_id}/memories` disregards `order_by` and `order`, or rejects a `depth` of `2` with a 400 error, it is following the newer list rules. Under them the server fixes a stable order, `depth` takes only `0` or `1` or is left out, and `path_prefix` needs a trailing `/` and matches on complete path segments, not substrings. These rules were introduced with the `agent-memory-2026-07-22` beta header.